# Finding the Shared Boundary in a Claude Cache Pre-Warm Request

A pre-warm on the Claude API is useful only to the extent that it overlaps with the real requests that follow. The request sets `max_tokens: 0`, which makes the API run prefill, write the prompt cache at the `cache_control` breakpoint and return at once. Sent at startup or on an interval, it spares the first real request the latency of a cache miss. Output tokens billed are zero, while the ordinary cache-write charge shows up in `cache_creation_input_tokens`.

Prompts render in the order `tools`, `system`, `messages`, and caching is an exact prefix match. A pre-warm and a real request typically agree on tools and system text, then diverge at the user message. The pre-warm fills that slot with a placeholder:

```json
{"role": "user", "content": "warmup"}
```

Its wording is arbitrary as long as it is not whitespace. The text is read in prefill and receives no answer.

The breakpoint belongs on the last block before the divergence, either the system prompt or the tool definitions:

```json
"system": [
  {"type": "text", "text": "<large shared prompt>", "cache_control": {"type": "ephemeral"}}
]
```

Two placements cross that boundary. Marking the placeholder itself includes text that real users do not send. Top-level automatic caching has the same effect, because it would key the cache to the placeholder, so a pre-warm uses an explicit marker.

Locating the boundary also shows when to skip pre-warming. If the prefix differs per request or per user, no shared block exists to mark. If the shared part is small or below the cacheable minimum, the penalty of a cold write is negligible and a warm call has little to remove.